Five modules can each get a test writer from a single listing in Claude Managed Agents (beta), because a coordinator (the delegating agent) may spawn any listed agent many times. Those five copies occupy one place in the roster. They do count toward the session's ceiling of 25 child threads, which includes idle ones. The roster's own ceiling is 20 unique agents, and it applies to `subagents.predefined_agents` in a `multiagent_20261001` block.